**Getting a skill edit to the hosted merchant agent (anthropics/commerce-agents)**

To change a skill of the hosted merchant agent in the anthropics/commerce-agents repository, edit the skill and deploy again. A live deploy uploads the five skills, creates the agent on Managed Agents and prints its id:

```bash
scripts/deploy_managed_agent.sh merchant-agent/managed-agents/merchant-agent --live
```

Without `--live`, the script does a dry run. The deploy picks up the edited skill because of a relative path, `../../skills/`, written in the agent's manifest file, `merchant-agent/managed-agents/merchant-agent/agent.yaml`.